`BetaCacheControlEphemeral.builder().build()` produces the cache marker for a tool result in the Claude Java SDK's beta tool runner. It is passed to `cacheControl` on a `BetaTextBlockParam` builder, next to the `text` that should be cached. `Block.ofText` wraps the finished text block, `List.of` collects it, and `Content.ofBlocks` makes the value that the runnable tool returns. The marker stays on the inner block because the Java runner does not currently support one on the outer `tool_result` block.

```java
String largeResult = "..."; // a long document worth caching
return BetaToolResultBlockParam.Content.ofBlocks(List.of(
    BetaToolResultBlockParam.Content.Block.ofText(
        BetaTextBlockParam.builder()
            .text(largeResult)
            .cacheControl(BetaCacheControlEphemeral.builder().build())
            .build())));
```